A short, routine job, such as labeling a support ticket as billing, bug or feature request, can finish sooner and use fewer tokens if Claude skips the reasoning that comes before its answer. A job made of several steps gets worse results under the same treatment. On Claude Platform, this trade of multi-step quality for time and tokens is called turning off thinking, and it is available through the Messages API on models that permit it.